**Q: The output log for Claude Code in VS Code used to be full of debug lines. Now it goes quiet after start-up. Did logging break?**

Nothing broke; the threshold changed. In the Claude Code VS Code extension, version 2.1.333 (November 30, 2026) changed the output log so that Claude Code's debug lines after start-up show only at log level Debug. At other log levels, those later debug lines do not appear.

When you are troubleshooting something that happens mid-session, set the log level to Debug and then reproduce the problem so the debug lines show in the output log. The change was specific to the VS Code extension and to debug lines that come after start-up.